**We deploy a backend service to servers that already have an identity provider. What's the intended way for it to prove who it is to Claude?**

Use Workload Identity Federation. It is the Claude API authentication method meant for two settings: CI, and servers that have an identity provider. Your deployment matches the second one.

Federation is not limited to code built on a client SDK. If the service makes direct HTTP requests to `https://api.anthropic.com`, it can get an access token through Workload Identity Federation and send it like this:

```
Authorization: Bearer <token>
```

Keep the token out of `x-api-key`, since access tokens don't belong in that header. CLI sign-in with `ant auth login` is the method for a developer's own computer, so it is not the recommended choice for these servers.